**Worked example: building authentication with Claude Code, one test at a time**

Suppose a developer who is new to Claude Code, Anthropic's agentic coding tool, needs an authentication feature and is about to ask for all of it in one message. Anthropic's article on scaling agentic coding across an engineering organization identifies this as a predictable problem: new users sometimes hand over overly broad tasks without sufficient context and get frustrating results. It recommends test-driven development, in which tests are written before the code, because that supplies structure and clear success criteria.

**Check the request.** The developer asks whether a colleague would understand it. If the answer is no, the developer anticipates the colleague's questions and answers them upfront. Anthropic notes that clear communication with AI tools takes practice.

**Define success in tests.** The tests spell out required functionality, edge cases and error handling. A focused command looks like this:

```
write tests for user registration
```

**Implement against them.** The follow-up command is equally narrow:

```
implement the registration logic to pass these tests
```

The aim is just enough code to make one test pass at a time. For authentication, the order might be basic login validation, then password hashing, then session management.

**Verify each step.** The developer runs the tests and reviews the changes before going on. Claude Code can help analyze the test results, but the scope should not grow until the current functionality works.

**Handle new requirements the same way.** Tests come first and implementation follows, which according to Anthropic prevents scope creep and maintains quality.